**Placing `"cache_control": {"type": "ephemeral"}` in a cited Claude request**

`"cache_control": {"type": "ephemeral"}` marks content for prompt caching in the Claude API. With citations, it belongs on the top-level `document` block, since the citation blocks generated in responses cannot be cached directly. Later requests with the same document benefit from the cached content and still receive cited answers. In the Python SDK, with `long_document` holding text that reaches the minimum cacheable length, the block reads:

```python
{
    "type": "document",
    "source": {
        "type": "text",
        "media_type": "text/plain",
        "data": long_document,
    },
    "citations": {"enabled": True},
    "cache_control": {"type": "ephemeral"},
}
```